**Q: Halfway through our measured Claude API latency search, it's clear the plan needs more than was approved, and the approver is unreachable. Stop, overspend, or what?**

Cut the plan to fit the approved amount and say so in the report. That is the rule when nobody is there to ask. If the approver were available, you would go back to them with what fits and what would be left out, and get that approved. Outgrowing the approval is the only reason to go back at all.

For the next search, remember that the budget for measuring is set in both dollars and time. It can fund the whole plan, or a smaller plan that states what it leaves out.